A bash smoke test for a volcano-science museum chatbot should print "rescued" only when the backup model actually answered in place of Claude Fable 5.2. The first version looked for evidence of the backup alone and never asked whether the backup had said no as well.

For Claude API calls using the beta `fallbacks` parameter (header `anthropic-beta: server-side-fallback-2026-07-01`), the check takes two conditions. A `fallback_message` entry in `usage.iterations` is the served-by signal, and it covers sticky turns, which have no `fallback` content block. The `stop_reason` test is needed because the fallback model can also refuse.

```bash
if [ "$(echo "$response" | jq -r '.stop_reason')" != "refusal" ] && \
   echo "$response" | jq -e '[.usage.iterations[]? | select(.type == "fallback_message")] | length > 0' > /dev/null; then
  echo "rescued"
fi
```

Here `$response` holds the JSON body returned by curl.